Building a new request on the back end, instead of forwarding what a browser sent, is the way to relay web traffic to the Claude API. A request forwarded unchanged counts as a browser request: it needs `anthropic-dangerous-direct-browser-access: true`, and settings that block browser requests reject it. The API treats it that way because the forwarded copy still carries the header the browser added, `Origin`.